A trainer at a wealth management firm is writing a one-page handout for advisors who use the CAIS platform and plan to add its research plugin to Claude. She wants the handout to show the exact names of the tools that come with it, spelled correctly, so that colleagues recognize them.

The plugin is CAISey, which its listing in Anthropic's Claude marketplace describes as an AI-assisted research and information tool embedded directly into the CAIS platform. Under the heading "Tools", the listing names four:

```
ask_caisey
get_caisey_session
list_caisey_sessions
render_citation_page
```

All four are written in lowercase with underscores. One detail is easy to mistype: get_caisey_session ends in the singular, while list_caisey_sessions ends in the plural. Three of the names contain "caisey", and render_citation_page is the one that does not.